The platform team at a travel agency treats its itinerary-building Claude plugin as frozen. Their CI job chose a version, later CI uploads have stayed out of members' hands, and the runbook now says that nothing can go live unless the pipeline approves it.

That runbook line overstates the guarantee. In the Plugins API for Claude Enterprise organizations, setting `served_version_id` with `POST /v1/organizations/plugins/{plugin_id}` pins the plugin, and each upload after that is stored without being served. The pin always holds back the pipeline's own uploads. It does not always hold back a version that an administrator saves in claude.ai, which can become the served version.

The pipeline should therefore keep its own record of the version ID it wants served and send the `served_version_id` request on every run, including runs that promote no build. Each successful request sets the pin through the API again and cancels any wait.